**Labelled "unlimited" by mistake**

Mei built a staff portal that shows a green "unlimited" badge whenever a spending cap comes back empty. A designer wearing that badge turns out to have a monthly cap after all, and asks why the portal said otherwise.

The portal reads List Effective Spend Limits, the Claude API endpoint `GET /v1/organizations/spend_limits/effective` for Claude Enterprise organizations (Claude Console organizations are not supported). An `amount` of `null` there means that no limit applies for that row's `period`, and says nothing about the others. Each period resolves independently, so another period may still cap the same member. Two excerpts for the designer could look like this:

```json
{ "period": "daily", "amount": null }
{ "period": "monthly", "amount": "50000" }
```

Mei should show the limit per period, and check all of a member's rows before describing that person as uncapped.